# Troubleshooting: a self-hosted Claude Managed Agents rollback fails to start or refuses requests

These entries apply to a deployment that used workload authorization grants (WAG, in beta) and then returned to an older release. Grants let the server obtain an OAuth access token per agent from the authorization server that protects an MCP server. The server setting is `agent_identity.wag`, and vaults hold credentials of type `wag`.

**The old release is 0.17 or earlier and won't start.**
Check whether `agent_identity.wag` is still set. Releases up to and including 0.17 have no grants, and they can't start while that setting is present.

**The old release has grants, yet it won't start.**
Look for `client_id` under `agent_identity.wag`. A release that lacks `client_id` under that setting can't start when it is set.

**The server won't start after hosts were taken out of the MCP allow settings.**
A rollback requires keeping certain hosts out of the old release's `mcp` lists and `CMA_MCP__ALLOWED_HOSTNAMES`: the host of each `wag` credential and the host of each authorization server. Another setting may still list those hosts and block startup. Remove them from that setting as well, and remove any entry that the change leaves empty.

**Environment and skill requests are refused on 0.17 or earlier.**
Clients are probably still sending the `self-hosted-2026-12-01` beta, as in this header:

```
anthropic-beta: managed-agents-2026-04-01,self-hosted-2026-12-01
```

A 0.17 or earlier release refuses that beta on environment and skill requests, so have clients stop sending it. In the steps for giving an agent access under a grant, only the request that adds the `wag` credential needs it.